"Edit with Claude" is a button for targeted changes in a Claude artifact that is a doc or Markdown document. Highlight the text you want changed, click "Edit with Claude," and type your request. Claude makes the edit where you marked it, so you don't have to describe which section you mean. You can also simply ask Claude to change an artifact. One made from a template accepts direct edits too, such as typing in a doc, editing a slide, or moving elements on a design canvas, and it updates live as you work.